**A "disabled" rejection that mentions `budget_tokens`**

If a Claude API request with `thinking: {"type": "disabled"}` fails with a 400 saying `Thinking defaults to adaptive mode when not specified` and pointing to `"thinking.type.enabled"` with `"budget_tokens"`, the model is Claude Mythos Preview. Its thinking can't be turned off, so the remedy matches every always-on model: send no `thinking` field and get adaptive thinking. The message mentions extended thinking because no other always-on model accepts that mode.